**Glossary: terms for Claude model selection**

**Selection criteria.** Three factors govern the choice of a model on Claude Platform. Capabilities are the features that the application needs. Speed is how quickly the model must respond. Cost is the budget, counted for development as well as production usage.

**Fast mode.** An option that targets the speed criterion. It raises output speed by up to 2.5x, carries premium pricing, and is available only on supported models.

**Effort.** A parameter, supported by several Claude models rather than all of them, that trades intelligence for speed and cost. Changing it often gives a better result than changing the model. Begin at the effort level recommended for the model in use, and let evaluation results decide later adjustments.

**Efficiency-first.** One of two general ways to select the first model to test. The developer begins on a faster, more cost-effective model such as Claude Haiku 5.5, and moves up only when a specific capability gap makes an upgrade necessary.

**Capability-first.** The other general way. Work begins on a highly capable model, Claude Opus 5.6, and optimization for efficiency follows later.

**Evaluation set (evals).** Benchmark tests written for one particular use case. When the question is whether to upgrade or change Claude models, having a good evaluation set matters more than any other step. Candidate models are tested with the application's actual prompts and data.

**Comparison dimensions.** The three things to compare across candidate models: accuracy of responses, response quality, and handling of edge cases. The final step weighs the measured performance against cost.